**Claude for Word: third-party platform deployment**

Claude for Word, Anthropic's add-in for Microsoft Word, can be deployed through a third-party platform. When an organization routes its AI traffic through Amazon Bedrock, Google Cloud Vertex AI, Microsoft Foundry, or an LLM gateway, an admin can roll out the add-in without individual Claude accounts for the people who use it. In that setup, the models shown in the add-in come from the connected platform and the admin's configuration, not from Claude.ai model access settings.